A café chain's reporting app should calculate sales trends and produce a summary file for managers. The developer wants those figures computed by real code, and he has been pricing out a locked-down machine where generated scripts could run.

The code execution tool (`code_execution`) on the Claude API does that work. It runs Python and Bash code in a sandboxed container to analyze data and generate files. Because it is a server tool, it runs on Anthropic's infrastructure, and his application needs no handler code. He offers it to Claude Opus 5.6 (`claude-opus-5-6`) through the `tools` parameter and sees results directly, unless it is called in the same group of parallel tool calls as one of his client tools, which run in his own application. The bash tool is a different option: it is a client tool, so his application would run those commands itself.